**If I enable the Google Drive connector in Claude, won't every employee be able to ask about files they're locked out of?**

No. In connected systems Claude sees only what the user has access to, because each person signs in to the connected tool with their own account. If a staff member can't open a file in Drive, Claude can't open it for them. Making a connector available doesn't hand Claude anyone's login.

There are two exceptions, both set up on purpose. A custom connector (one your IT team or a vendor builds) that uses one shared login reaches whatever that login can access. With enterprise-managed authorization, IT authorizes a connector once for everyone. Check whether your organization uses either before describing access to staff.